**Q: Our shared client wrapper fills in `top_p` and `top_k` defaults on every request. Fine to leave that in place for Claude Fable 5.2?**

Change the wrapper so that it leaves them out. Requests to Claude Fable 5.2 (`claude-fable-5-2`) should omit all three sampling parameters: `temperature`, `top_p`, and `top_k`. Some values of these parameters return a 400 error on this model, so a default injected by a wrapper can make calls fail even though your application code never set it.

Hunting for a value that happens to pass isn't the recommended route; the guidance is to not send the fields. Check for a `temperature` default while you're in there, since it falls under the same rule as `top_p` and `top_k`.